Two kinds of financial work organize the agent templates that Anthropic has shipped for Claude. Work in finance and operations is covered by Valuation reviewer, Statement auditor, Month-end closer, KYC screener, and General ledger reconciler. Work in research and client coverage is handled by Market researcher, Model builder, Earnings reviewer, Meeting preparer, and Pitch builder. Together these five and five make up Anthropic's ten pre-built finance agent reference architectures.